**Must I set up a vault before the tunnel demo will work? And what counts as passing?**

Skip the vault. In the MCP tunnels quickstart for Claude Platform (research preview), the MCP server card in the Claude Console may show **Connect** or **Needs vault**, and you can disregard both here because the sample server requires no authentication. That reasoning applies to the sample; it isn't a rule for servers that do authenticate. Once the session is created, send this message:

> Use the hello tool to greet tunnel.

A pass looks like a tool call followed by its result. When you see those two things, the tunnel is verified end to end, from Claude to the private server.